**Ops wants a dashboard gauge for our committed priority tokens on the Claude API. What data can I feed it, and in what format?**

Use the response headers. A request sent with `service_tier="auto"` to a model that has a Priority Tier commitment returns six of them, three for input tokens and three for output tokens:

```text
anthropic-priority-input-tokens-limit: 10000
anthropic-priority-input-tokens-remaining: 9618
anthropic-priority-input-tokens-reset: 2025-01-12T23:11:59Z
anthropic-priority-output-tokens-limit: 10000
anthropic-priority-output-tokens-remaining: 6000
anthropic-priority-output-tokens-reset: 2025-01-12T23:12:21Z
```

Parse the `limit` and `remaining` headers as numbers and the `reset` headers as timestamps. Build separate gauges for input and output, because each has its own values, including its own reset time, as the example shows. Priority Tier serves existing commitment holders only, and service tiers are legacy.